Lucia posted in her team's alerts channel at 5pm and logged off. She wonders whether a midnight alarm will ping her just because she spoke last.

The claude-tag-oncall plugin for @Claude Tag covers the case where an alert fires with nobody around and Claude's agent connectors (admin-configured tool connections) don't reach the needed data. Claude then tries once to raise the current oncall and the person most recently active in the channel. The latter applies anytime during the workday; outside roughly 8am–6pm local, it applies only to someone active within the last hour, which excludes Lucia at midnight. If nobody answers, Claude keeps investigating, read-only, from the alert's payload and whatever its connectors reach, rather than stalling. Beyond that one attempt, @-mentions are limited to the urgent-group and needs-a-decision exceptions.